Samir, a graduate student running analysis scripts, starts long tasks in Claude Code and then turns to other work. He keeps forgetting to connect Remote Control when he opens a session, and he keeps switching back to the terminal to see whether the task has finished.

Two Claude Code settings cover both habits. `remoteControlAtStartup` connects Remote Control automatically when a session starts, so he has no step to remember. `preferredNotifChannel` chooses how task completion is signaled: a terminal bell or a desktop notification.

Either key can go in any settings file, whether user (`~/.claude/settings.json`), project (`.claude/settings.json`), local (`.claude/settings.local.json`) or managed, the settings an organization deploys. Samir writes both into his user file.